A kitchen-appliance maker has Claude run a cleanup script that retires outdated plugins. Each call is refused with `403`, so the developer assumes that the key lacks permission and asks for a new one.

A `403` from the Plugins API has several causes, and `error.details.error_code` helps separate them. Here it reads `sandbox_egress_restricted`. That code means the request came from a sandbox in which Claude runs code, and the sandbox has restricted network access. The problem is where the request originates, so the fix is to send it from outside the sandbox.

The developer can take the script and run it on the company's own server, using the Claude Enterprise organization's Enterprise Admin API key. Deleting plugins uses `DELETE /v1/organizations/plugins/{plugin_id}`, which accepts the `write:plugins` scope.